A freelance publicist sits down on Monday to plan a client's week and finds that the link between Claude and her scheduling account has dropped. She also isn't sure that she was working in the right client's space last time.

Both troubles fall to the `setup` skill in the JuzPost - Social Media Scheduler plugin for Claude. The skill connects JuzPost in the first place and reconnects it later, and it picks the workspace. It also handles four kinds of problems with the JuzPost tools: sign-in, a disconnected connector, workspace and access. The connector in question is the plugin's Juzpost connector, which connects to www.juzpost.com. Her dropped link is a disconnected-connector problem, and her doubt about the client's space is a workspace matter. The same skill answers the question "what can JuzPost do".